Hana hosts her company's catalog of Claude Code plugins, known as a marketplace, and wants to test everything in it at once. She starts `claude --plugin-dir` with the top folder of the catalog. The session opens with no error, but none of the skills, agents, or hooks are there.

The flag expects a single plugin's root directory, the one containing `.claude-plugin/plugin.json`. Pointed at a marketplace root, Claude Code doesn't read `marketplace.json`, so a plugin under `plugins/` doesn't load, and no error is shown. Before v2.1.281, Claude Code loaded a marketplace root as one empty plugin named after that directory.

Hana points the flag at the plugin directory itself:

```shell
claude --plugin-dir ./my-marketplace/plugins/my-plugin
```

She then opens **Installed** in `/plugin` and checks that the details pane lists the plugin's components.